Monitoring data from three regional offices lands in one dashboard, and Mei, a site reliability engineer, cannot tell which office's Claude Desktop installs produced which records. She has been guessing from timestamps.

OpenTelemetry, the standard used for this export, has resource attributes: labels that describe where telemetry comes from. Claude Desktop v1.5354.0, released 2026-04-29, added a managed configuration key for them, `otlpResourceAttributes`, whose type is `object`.

On machines under MDM (device management), Mei deploys `otlpResourceAttributes` through a plist or the registry. For non-MDM users with a local file, or for bootstrap remote configuration, the same setting is written as `resourceAttributes` inside `otlp`:

```json
{
  "otlp": {
    "resourceAttributes": "<object>"
  }
}
```

She replaces the placeholder with an object holding each office's attributes, and confirms that the installs are on v1.5354.0 or newer.